A community radio station's playlist tool renews DJs' Claude logins in the background. On a 429 it resends instantly in a tight loop, and it keeps looping even when the error changes to `invalid_grant`.

Signing in with Claude, a Beta Service, sets out how refresh retries work. The loop gets one thing right: after a 429, a 5xx, or no response at all, the app retries with the same `refresh_token`. The timing is wrong, though. If the response has a `retry-after` header, the app must wait at least that long before retrying.

The `invalid_grant` error calls for different handling. A retry receives it when the earlier request did complete, meaning the token was already replaced. The playlist tool should stop retrying at that point and send the DJ through sign-in again.